Where can a client learn why its connection was denied under NVIDIA OpenShell 0.1.2's docker driver? Anthropic's claude-quickstarts openshell-policy project saw denials arrive as refused connections, without the documented HTTP error and JSON body. It asked that OpenShell either send that structured response or document the actual behavior of the driver's transparent mode. Such documentation, in the project's proposal, would state that denied means refused and that the only place holding the reason is `/v1/denials` on `policy.local`.